Prefill, in the beta Claude Messages API, means making the final entry of `messages` an `assistant` message. The response content then continues immediately from the text of that message, which constrains part of the model's response. Support depends on the model: on models that don't support prefill, a request ending with a partial `assistant` response returns a 400 error.

```json
[
  {"role": "user", "content": "What's the Greek name for Sun? (A) Sol (B) Helios (C) Sun"},
  {"role": "assistant", "content": "The best answer is ("}
]
```